Filling in the mail block for a comics publisher's release-calendar agents, a developer types `password:` under `username:` out of habit. The cluster runs Kubernetes.

That line doesn't belong in the settings file of a self-hosted Claude Managed Agents server. `mail.password` is marked environment only, and the server takes it as `CMA_MAIL__PASSWORD`. On Kubernetes, the value goes in the `cma-server-keys` Secret, or the one named by `server.secretName` if that is set. He first reads the password without leaving it in shell history, running this command alone:

```bash
IFS= read -rs SMTP_PASSWORD
```

Then he patches the Secret, which keeps its other keys:

```bash
[ -n "$SMTP_PASSWORD" ] && printf '{"data":{"CMA_MAIL__PASSWORD":"%s"}}' "$(printf %s "$SMTP_PASSWORD" | base64 | tr -d '\n')" \
 | kubectl -n cma-server patch secret cma-server-keys --type merge --patch-file /dev/stdin
unset SMTP_PASSWORD
```

Object names differ if the values file has `earlierNames: true`. On Docker Compose, the variable goes in `.env` instead. A restart follows either way.